Patterns, tooling and lessons carried over from earlier work give one AI startup a head start each time it walks into a new account. Pooja Brown put a number on that head start when Anthropic interviewed her as CTO of Tribe AI: the company is "already starting from 60" rather than from zero, she said, because of everything it has already built.